Some claude.ai organizations have no **Security posture** row in their custom roles, including those on a HIPAA-ready Enterprise plan. In such an organization, access to the Security posture page has no partial level: whoever gets in can view, attest, clear an attestation, and switch the page off or on. That full set of abilities belongs, in any organization with Security posture available, to three roles: **Owner**, **Primary owner**, and a custom role with **Owner access**.